The owner of a small yoga studio is laying out a printed class guide. She has settled on the earthy greens of a theme she found, but her headings and paragraphs are still in whatever lettering the program chose, and she asks which fonts are meant to go with those colors.

Her theme is Forest Canopy, part of the theme-factory skill in Anthropic's anthropics/skills repository on GitHub. A skill there is a folder of instructions, scripts and resources that Claude loads for specialized tasks. The Forest Canopy file names two typefaces, one for each kind of text. Headers are set in FreeSerif Bold, and body text is set in FreeSans.

To follow the theme, she puts the title and every class heading in FreeSerif Bold, then switches the descriptions beneath them to FreeSans.